**Q: I set up local MCP servers for Claude Desktop a while back by hand-editing JSON and installing dependencies myself. Is that still what I have to tell my colleagues to do?**

No, they can skip that work by using desktop extensions. A desktop extension is a single-click installable package, distributed as an .mcpb file, that installs and manages a local MCP (Model Context Protocol) server in Claude Desktop. It takes the place of configuring JSON files manually and looking after dependencies yourself. The experience is comparable to adding a browser extension, except that what lands on the computer is a local MCP server. Your colleagues will find extensions in Claude Desktop under Settings > Extensions.